HTTP 200/3xx responses with valid HTML or JSON, as opposed to generic 404/502 pages, are what a Zoom App's endpoints should return when tested from a shell. Running `curl -sS -i "$ZOOM_APP_URL"` shows whether the app URL is reachable and serves HTML. The OAuth callback's reachability is tested with `curl -sS -i "$ZOOM_APP_CALLBACK_URL"`, and `curl -sS -i "$ZOOM_APP_BASE_URL/api/config"` checks that the backend token/config endpoint returns JSON. The Zoom plugin's Zoom Apps SDK preflight runbook lists them as its Copy/Paste Validation Commands.